**File checks with inference hooks in Claude Enterprise**

Inference hooks are the link between Claude and the data security tools that an organization already uses. File checks build on that link. When someone attaches a file in a chat or project, including chats in the unified Claude experience, the organization's tools can allow or deny it. The decision can be based on the file's content or on its Microsoft Purview sensitivity label, the classification a company uses for files and email.

The organization writes the allow and deny rules itself, in its own data security tools. A file that the tools deny isn't stored, and it isn't passed to Claude.

Two settings shape how file checks are adopted. For existing inference hook customers, file checks are off by default. Sending file content is also a separate setting, which means an organization can have its tools check sensitivity labels without sending the file itself.

Coverage is incomplete. Anthropic states that file checks don't cover every file or every Claude surface, and it points customers to its documentation for what is and isn't checked.

File checks were in beta as of Anthropic's December 9, 2026 announcement. They shared that status with two other Claude Enterprise features, sensitivity label IDs in the Compliance API and connector visibility, and availability varied by organization. Microsoft Purview label blocking, a separate feature announced the same day, was generally available for Claude Enterprise.